**Q: I've built plenty of dense finance one-pagers. What look and type settings does the S&P Global plugin's sales tear sheet call for?**

The Sales/BD template of the S&P Global tear-sheet skill is meant to be the warmest, most readable of the tear sheets. Its content stays rigorous, but the formatting should feel like a briefing memo and not a data terminal. Body text uses the full 9pt (size: 18) with no compression, because readability takes priority over density. Body paragraphs get 1.15x line spacing, which is slightly more generous than the default. The formatting notes describe this template as the one where whitespace is a feature and not waste.